Before any slow job has started, and again after all of them have ended, a model such as `claude-opus-5-6` can still ask your code to wait. Nothing on the API side replies to that request, so your loop needs a branch for it on every response. The request is a `tool_use` block named `wait`, and it becomes possible once the async tools wait tool is declared on the Claude Messages API (Claude Opus 4.8 and newer):

```json
{ "type": "wait_20261101", "name": "wait" }
```